**Why the nightly summary job stopped overnight**

Priya maintains a job that summarizes support tickets with the Claude API every night. This morning every request from the job was refused, although nobody had touched the code. A teammate mentions that he switched off a few keys yesterday during a tidy-up.

That explains the symptom. When a key is turned off through the Claude API's Disable API Key endpoint (`POST /v1/organizations/api_keys/{api_key_id}/disable`, a beta organization endpoint), two things follow: the key's `status` becomes `inactive`, and requests that use the key are refused. The refusals continue until the key is enabled again.

Priya compares her job's key with the ones her teammate disabled and finds a match. Retrying the job will not help while the status is `inactive`, so she asks for the key to be enabled again before tonight's run.